Cohort retention curves are read by their shape in the metrics-review skill of Anthropic's product-management plugin. An initial drop-off signals an activation problem, a steady decline signals an engagement problem, and flattening is good because it shows a stable retained base. The skill also compares cohorts over time: newer cohorts retaining better than older ones means product improvements are working. It advises segmenting retention by activation behavior too, such as users who completed onboarding versus those who did not, or users of a given feature versus non-users.